**Q: If I leave `inference.metadata.user_id` blank on self-hosted Claude Managed Agents, the server skips that field, correct? Our proxy dislikes it.**

No, the field still goes out. With the setting unset, the server sends the label `cma-server` as `metadata.user_id`, and there is no way to turn `metadata.user_id` off. If the provider or a proxy rejects it, every model call fails, so your proxy has to accept it.

The setting, `CMA_INFERENCE__METADATA__USER_ID` as an environment variable, changes only the value. It holds one identifier that the server attaches to every model call and prints in its startup log. It applies to the `anthropic` and `foundry` providers, and to `gateway` with `format: anthropic-messages`.